**Capping iterations in a Claude Code workflow**

A run of the Claude Code GitHub Action costs GitHub Actions minutes and tokens, and limiting its iterations lowers both. If you want Claude to get no more than, say, five conversation turns in a run, state that number in `claude_args`, the input that forwards CLI arguments to Claude Code. The argument that sets the turn limit is `--max-turns`.

```yaml
- uses: anthropics/claude-code-action@v1
  with:
    claude_args: "--max-turns 5"
```